**Zoom Virtual Agent sync endpoints: Get sync and Create sync request**

Get sync and Create sync request are the two sync endpoints in the Knowledge Management group of Zoom Virtual Agent (ZVA). The granular OAuth scopes reference in the partner-built Zoom plugin's oauth skill (anthropics/knowledge-work-plugins) lists each with a single admin scope and no plain form. Get sync uses `zva:read:km_kb:admin`. Create sync request uses `zva:update:km_kb:admin`, which is an update scope rather than a write scope, despite the word "Create" in the endpoint's name.